When a task is complex, a skill should divide its operations into steps that are clear and that follow one another in order. Placement matters as well: giving Claude an overview of the whole process near the start of the skill's SKILL.md file is often helpful. This guidance appears under the heading "Sequential Workflows" in `workflows.md`, the workflow patterns reference of the skill-creator skill in the anthropics/financial-services GitHub repository from Anthropic.